`max_tokens` covers thinking as well as the visible reply. On Claude Fable 5.2 and Claude Mythos 5.2 it is a hard limit on total output, thinking plus response text, so it should be large when effort (the token-spending setting) is `high` or above. On Claude Opus 5.6, thinking counts toward the limit even when the thinking content isn't returned, so room must be left for it. The field is named `maxTokens` in the Java and PHP SDKs and `MaxTokens` in the C# and Go SDKs.